# Design note: separating a queue dashboard from sandbox workers

Our system on Claude Models on Google Cloud (Anthropic managed) has two components that touch an environment's work queue: a dashboard that displays it and self-hosted sandbox workers that process its items. Access runs through Google Cloud IAM, so each component gets its own predefined role.

**Environment permissions by role.** `roles/claude.viewer` shares `environments.get` and `environments.list` with the higher roles. Creating, updating, archiving and deleting environments, plus `environments.processWork`, are limited to `roles/claude.user` and `roles/claude.admin`.

**Dashboard: Viewer.** The dashboard calls `GET /v1/environments/{environment_id}/work`, `GET /v1/environments/{environment_id}/work/{work_id}` and `GET /v1/environments/{environment_id}/work/stats`. All three need just `environments.get`. It must not use `GET /v1/environments/{environment_id}/work/poll` to fetch data, because that GET route sits under `environments.processWork` and would return HTTP 403 for a Viewer.

**Workers: User.** A worker polls, then acknowledges, updates, heartbeats and stops items through `POST /v1/environments/{environment_id}/work/{work_id}` and its `/ack`, `/heartbeat` and `/stop` routes. One permission, `environments.processWork`, authorizes those actions, and `environments.update` is a separate permission that does not stand in for it. User covers a worker's full set of needs, as does Admin. Viewer fails on two counts: it cannot process work, and without `sessions.update` it cannot send tool results.

**Accepted consequence.** Predefined roles are bundles, so a worker with User also holds `environments.update`, `environments.archive` and `environments.delete`.